**Which nonprofit tutorial fits which role**

People using Claude through the nonprofits partnership have a Claude Academy tutorial for each of two audiences. Any user can take the 2-minute one, titled "Claude for nonprofits partnership guide for all users." An admin has a longer option of 4 minutes, which goes by the name "Claude for nonprofits partnership success guide for admins."